**Full or abbreviated SHAs in Claude Code's Bash commit telemetry**

A query that matches Claude Code commits by SHA has to handle two lengths. When the new commit is the HEAD of the session's working directory, the full SHA is logged, and in any other case git's abbreviated SHA is logged. The branch is recorded beside it, except on a detached HEAD, where it is left out. These values are `git_commit_id` and `git_branch`. The Bash tool writes them into `tool_parameters` on the `claude_code.tool_result` OpenTelemetry event after a successful `git commit`, provided `OTEL_LOG_TOOL_DETAILS=1` is set.